Print statements are scattered through a stunt-choreography planner for film crews, because its developer can't tell what happens after Claude declines a request. The planner uses client-side fallback, the beta SDK middleware that retries refused requests on a list of models, and three checks answer most questions about it.

To learn which models ran, read the response: its `model` value and its `fallback` blocks show them.

To confirm that the fallback credit applied, read `usage.fallback_credit`. Do this on a non-streaming response.

To log each attempt, add SDK middleware of your own and register it after the fallback middleware. In that position it sees every request, which includes the retries.

With these in place, the developer can trace a declined fight-scene request from the first model to the one that answered, and can remove the print statements.